How many times should a failed removal be tried again? A developer at a car-rental firm hard-coded five attempts for clearing out expired seasonal projects, which wastes calls on some failures and gives up too soon on others.

The Compliance API answers the retry question per response. When a project or file delete in the new projects experience returns a 503 with `error.details.error_code` set to `deletion_not_run` (the delete could not run), the `x-should-retry` response header decides:

- `true`: retry with exponential backoff. The condition can last for a while.
- `false`: do not retry, because a retry returns the same response.

```python
code = resp.json()["error"].get("details", {}).get("error_code")
if resp.status_code == 503 and code == "deletion_not_run":
    retry = resp.headers.get("x-should-retry") == "true"
```

This Python check replaces the fixed count. An earlier call might already have deleted the project, which is worth verifying after a failure.